**A polite refusal that Claude reads as an ordinary result**

Tunde builds a gym-booking connector for Claude. Class schedules are open to everyone, while reservations need a member account. Inside the reservation tool he added a check that returns a friendly error to anonymous callers, so his MCP server sends this:

```http
HTTP/1.1 200 OK

{"jsonrpc":"2.0","result":{"isError":true,"content":[{"type":"text","text":"Please sign in"}]},"id":1}
```

Members never get a way to sign in. Claude treats a `200` response with `isError: true` as an application-level tool failure. It hands the error text to the model as the tool's result, moves on, and shows no authentication prompt.

What Tunde wants is lazy authentication, where sign-in is deferred until a protected tool is called. For that, the HTTP request itself has to fail with `401 Unauthorized` and a `WWW-Authenticate` header, sent from his HTTP handler before the MCP SDK runs the tool.